The latest recorded start, meaning the start time saved for the most recent completed daily 15-day re-read, can determine `created_at.gte` for the next daily read of Security posture activities from Anthropic's Compliance API Activity Feed. When more than a day has gone by since that start, set `created_at.gte` to 15 days before it. When no start has been recorded, choose a date as far back as you need, because the feed keeps activities for 6 years.